**Q: So `last_sync_read_sha` can point at a commit whose content was rejected? Just checking I read that properly.**

You did. In items of the `anthropic_beta_plugin_marketplaces` data source in the Anthropic Terraform provider, `last_sync_read_sha` is the commit read by the last synchronization attempt that reached the repository, whether or not its content was then accepted. Check `sync_status`, the outcome of the most recent synchronization, alongside it.

An attempt that ends `failed_auth` or `failed_transient` leaves `last_sync_read_sha` unchanged. The attribute is null in two situations: until an attempt has first read the repository, and for a plugin marketplace that is not synchronized from a repository.